**What rules does `hooks/hooks.json` have to follow for the Claude plugin directory? One of my hooks calls an `http://` address.**

That address will block the plugin, because every HTTP hook needs an `https://` URL. The full set of requirements:

- The file is valid JSON.
- Its top level has a `hooks` object, a `modules` array for a mod, or both.
- Inside `hooks`, you use only the hook events and hook types listed in the hooks reference.
- Each HTTP hook has an `https://` URL.

Breaking any of these blocks the plugin. Invalid JSON shows in the report as **hooks.json is invalid**. These checks confirm that Claude Code can load the file.